**Questions and answers: who can get a federated Anthropic token from a Kubernetes cluster?**

With Workload Identity Federation (WIF), pods in a self-managed Kubernetes cluster exchange a projected service account token for an access token to the Claude API. A federation rule, through its `match` block, controls which tokens are accepted.

*Why does `audience` matter if a pod was never given a token meant for Anthropic?*

Each pod already holds a projected token with the cluster's default audience. When the rule omits the `audience` matcher, those ordinary tokens match it as well.

*How is that gap closed?*

Set `audience` on every rule, and repeat the value on the `serviceAccountToken` projection of the intended pod, for example `https://api.anthropic.com` in both places. Anthropic then rejects tokens with the default audience.

*What should `subject_prefix` contain?*

The narrowest choice names both the namespace and the service account, as in `system:serviceaccount:inference:inference-worker`, without a trailing `*`. A namespace-wide value such as `system:serviceaccount:inference:*` is appropriate only if every service account in that namespace should map to the same Anthropic service account.

*Can one rule serve several namespaces?*

Widening a rule is the wrong route. Create another rule and another Anthropic service account for each namespace.

*How can a developer confirm that the intended pod still gets in after tightening the rule?*

Look at the result of the exchange. Acceptance produces an `access_token` that starts with `sk-ant-oat01-` and an `expires_in` count of seconds. Rejection produces an opaque `401` `authentication_error` reading `Authentication failed`, and the Claude Console lists the deny reason at `platform.claude.com/keys/workload-identity?tab=history`.